**The audience of a JWT in Linked billing**

The audience of a JWT from your identity provider has to suit the place it is sent. A Linked billing back end (Claude Platform OAuth, beta) sends JWTs to two places. Federation, which gives access to the Claude API, requires the audience of your federation rule, and a rule with a blank audience expects `https://api.anthropic.com`. `auth.claude.com` receives the client assertion, which must have exactly one audience: the **Expected audience** on your app's **Client authentication** tab.